**Layout of the claude-code-playground entry template**

The entry README template in anthropics/claude-code-playground (`_template/README.md`) starts with the entry's name as a heading and one or two sentences on what the entry is and why it is being shared. Seven sections follow, in this order:

1. What this shows
2. Demo
3. How it was built
4. Run it
5. Notes / limitations
6. Dependencies
7. Third-party notices

An entry is one setup, skill or demo that the Anthropic DevRel team shares in the repository.